**Writing tests for my Claude Managed Agents setup. What should I expect at runtime when the agent hits a host that the environment doesn't list?**

Assuming a cloud environment with `limited` networking, the outcome depends on the tool.

A `web_fetch` call for a URL whose host isn't matched by the environment's `allowed_hosts` comes back as an error result, `url_not_allowed`. A `web_search` call handles the same host differently: results from it are left out. So test fetch by looking for the error code, and test search by checking that the host is absent from the results.

When you choose test URLs, remember that an `allowed_hosts` entry matches one exact host unless it begins with `*.`. None of this filtering comes from the environment under `unrestricted` networking or in a self-hosted environment.